In a genealogy app, a person record holds parents, who are person records too. The developer wanted Claude's scripts to save many relatives in one run, so she edited the save tool's definition. The Claude API then rejected the request with a `400 invalid_request_error` whose message included `Circular $ref detected`.

The message points at the tool's `input_schema`. It contains a recursive `$ref`, meaning a reference cycle such as a schema that refers to itself. Her edit put a code execution tool version in `allowed_callers`:

```json
"allowed_callers": ["code_execution_20260120"]
```

That line enables programmatic tool calling, in which Claude's code in a code execution container (version `code_execution_20260120` or later) invokes the tool. Custom tools with a cyclic schema cannot be enabled for it. The same schema is accepted for direct tool calling, so she can keep the tool direct-only or remove the cycle from the schema.